**Decision guide: where should the agent put this piece of work?**

An agent in self-hosted Claude Managed Agents on Kubernetes or Docker Compose can leave work in several places. Each sandbox stops after about 1 hour and the turn moves to a new one, so choose by what the work has to survive.

**It is scratch data that can vanish.** `/tmp` is acceptable. Its files are lost when the new sandbox takes over.

**It must last through the turn.** Use `/workspace`, the working directory. The new sandbox, which usually starts within about 2 minutes on Docker Compose and 6 minutes on Kubernetes, keeps those files, including any that an interrupted tool call left behind. That call runs again from the start, or returns an error if your client approved it, so avoid commands that cause harm when run twice.

**It lives only in a running process.** Background commands are not restarted in the new sandbox. Have them write their results to `/workspace`.

**Someone outside the sandbox needs it.** No API serves the working directory. Have the agent upload the files or run `git push`, or use the Files API, which downloads a session's outputs and can also attach input files. In a long turn, the agent should upload or push as it goes.

**It must outlast the volume.** Move it out of the sandbox. On Docker Compose, a session keeps its volume while it waits for your client or a worker to answer a tool call, but a session that continues after its volume was removed receives only new clones of its repositories and none of its other files.